When a team stops using a Slack channel for support work, its tools can be unhooked from that channel without touching the Bundle (the named set of access that holds them). The Claude Tag API, a beta limited to Claude Enterprise organizations, does this by deleting the attachment, known as a Bundle target. Only that attachment goes away, and any other one still gives Claude the access. In Python, pass the `btgt_` ID first and the `capp_` ID as `bundle_id` to `bundles.targets.delete`:

```python
client = anthropic.Anthropic()

result = client.beta.organization.claude_tag.bundles.targets.delete(
    "btgt_011CZkZpBv9yQd6wKhAr8MnU1CZkZwPd5fSj8tMxUr3ZcH",
    bundle_id="capp_011CZkZjLP1cWxj5EtMmdgbq",
)

print(result.bundle_target_id)
```